**Q: Okay, I've installed the C# LSP plugin and the csharp-ls server for Claude Code. My understanding is that it kicks in automatically and I just open my project. Have I got that right?**

You have. Once both the C# LSP plugin and the csharp-ls language server are installed, Claude Code automatically provides enhanced C# support. The plugin's listing in the Claude plugin marketplace says to open a C# project and start coding. As you work, you get intelligent completions, inline diagnostics and quick-fix suggestions. The automatic behavior depends on having both pieces, the plugin and the server, and the setup also requires .NET SDK 6.0 or later.